**`mode` is set per policy file in Claude Approvals**

`mode` belongs to each `.claude/approvals.yml` individually, so a root policy file and a directory's policy file can differ. In Claude Approvals, `observe` shows what rules would decide and `enforce` applies them. While the root policy file observes, none of its rules count under a directory whose own policy file enforces. That includes root rules marked `nested: inherit`, which would otherwise stay in force in subdirectories that have their own policy file.